"Do I need the quick check or the thorough one?" asks an operations manager who keeps his tasks in Anthropic's productivity plugin for Cowork and Claude Code. Most mornings he only wants his list reconciled with the tracker, but after a busy month he suspects promises have slipped through in messages.

The plugin's `update` skill has a mode for each need:

```bash
/productivity:update
/productivity:update --comprehensive
```

The first, default form syncs tasks from external tools, triages stale items and checks the plugin's workplace memory for gaps. The `--comprehensive` form does everything the default does and adds a deep scan of chat, email, calendar and docs, which flags missed todos and suggests new memories. The default covers his mornings, and the comprehensive mode is the one that looks for promises left in conversations.